An organization hosting its plugin marketplace on its inference gateway could reuse the app's inference credential for the fetch starting with Claude Desktop v1.32352.0, released 2026-08-17 for third-party (3P) deployments. This applied to a `url` marketplace, meaning a hosted `marketplace.json`, configured in the beta setting `allowedPluginMarketplaces`. The choice was made by setting `credentialKind` to `inferenceCredential`.